Tool use covers the gap between what Claude learned in training and what an application needs to know now. Fresh or external data, including current prices, today's weather and the contents of a database, has to be fetched. On the Claude API, anything outside the training data or specific to the developer's system needs a tool to retrieve it, and the result then flows back into the conversation.